**Where do I find what a query cost, and can I invoice from it?**

*New to the Claude Agent SDK. I want to show the price of each run and maybe charge my customers that amount.*

Read `total_cost_usd` on the result message, which is typed `SDKResultMessage` in TypeScript and `ResultMessage` in Python. It estimates the cost of all the steps (request/response cycles) that the `query()` call has run so far. When the call resumes a session, the session's earlier spend is included too. Don't charge customers from it. The SDK computes the number locally, and it can drift from your real bill when pricing changes, when the installed SDK version doesn't recognize a model, or when billing rules apply that the client can't model. Use it for development insight and approximate budgeting, never for end-user billing or financial decisions.